Tomás, a developer at a community library, has already cut the borrowing policies into pieces he likes. He knows the Claude API can return references to supplied text, but he isn't sure how to write the request so his pieces stay as he cut them.

He needs a custom content document, the citations document type in which the developer defines the chunks. It is a block of type `"document"` whose `source` has type `"content"` and holds a `content` list of text blocks. A `title` names the document, and `"citations": {"enabled": True}` turns citations on. In the Anthropic Python SDK:

```python
title = "Late Returns"
body = "Books returned late can be dropped in the outdoor bin."

document = {
    "type": "document",
    "source": {"type": "content", "content": [{"type": "text", "text": body}]},
    "title": title,
    "citations": {"enabled": True},
}
```

Tomás places the block in a user message's content when calling `client.messages.create`, with a model such as `claude-sonnet-5-5`.